Claude Code reports no sandbox when the SSH host runs Windows. For an organization whose Claude Desktop policy asks for a sandbox, a setting that refuses hosts without one therefore blocks Code sessions over SSH to Windows machines. That setting is `refuse` on the `sshHostSandboxUnavailable` key. Windows sessions can still start in the situations that `refuse` doesn't cover, for instance when the configuration requests no sandbox in the first place.